Locating the Y, U and V values for the pixel at column `x` and row `y` means knowing where each plane starts. In the partner-built Zoom plugin's Video SDK Windows guide, U starts `width * height` into the buffer and V starts `(width/2)*(height/2)` beyond that. Y uses the index `y * width + x`, while both chroma planes are read with one halved index:

```cpp
int uvIndex = (y / 2) * (width / 2) + (x / 2);
```

These offsets belong to the YUV420 loop inside the guide's `ConvertYUVToBitmap` function.